# Reference Note: Sample Sizes for SOX Control Tests

How many items should a tester examine to conclude that a control operated as designed? The audit-support skill in Anthropic's finance plugin, written to support SOX 404 assessments of internal controls over financial reporting, answers with two inputs: how often the control runs and how much risk it carries.

| Control frequency | Expected population | Low risk | Moderate risk | High risk |
|---|---|---|---|---|
| Annual | 1 | 1 | 1 | 1 |
| Quarterly | 4 | 2 | 2 | 3 |
| Monthly | 12 | 2 | 3 | 4 |
| Weekly | 52 | 5 | 8 | 15 |
| Daily | ~250 | 20 | 30 | 40 |
| Per-transaction (small population) | < 250 | 20 | 30 | 40 |
| Per-transaction (large population) | 250+ | 25 | 40 | 60 |

An annual control has a single occurrence, so its sample is 1 at every risk level. Quarterly controls use 2 items at both low and moderate risk and rise to 3 only at high risk. Daily controls share their figures with small per-transaction populations, and the largest recommended sample, 60, belongs to high-risk per-transaction controls with at least 250 items.

The skill also names five circumstances that push a sample upward:

1. The account or process has higher inherent risk.
2. No redundancy exists, because the control alone addresses a significant risk.
3. A control deficiency was identified in a prior period.
4. The control is new and was not tested in prior periods.
5. The external auditor relies on management's testing.

These figures are guidance for professionals. The skill states that it does not provide audit or legal advice and that qualified financial professionals should review all workpapers and assessments.